Key type determines whether a Claude Platform API key survives when a person is removed from a workspace, which is a division of an organization's API usage. A personal key stops working in that workspace shortly after its user is removed. A key in the Claude Code workspace is bound to the member who created it and stops working once that member is removed. A workspace key, meaning a legacy key without an owner, continues to work after the removal.